A cloud administrator, Viktor, has placed a gateway in front of Amazon Bedrock and wants the developers' coding assistant to send its traffic to that address. He was considering tricks at the network level to redirect the requests.

Claude Code has a direct control for this. The optional environment variable `ANTHROPIC_BEDROCK_BASE_URL` overrides the Amazon Bedrock endpoint URL that Claude Code uses, and it exists for custom endpoints and gateways. In Bash or Zsh, alongside the variable that enables Bedrock:

```bash
export CLAUDE_CODE_USE_BEDROCK=1
export ANTHROPIC_BEDROCK_BASE_URL=https://bedrock-runtime.us-east-1.amazonaws.com
```

The PowerShell form is:

```powershell
$env:ANTHROPIC_BEDROCK_BASE_URL = "https://bedrock-runtime.us-east-1.amazonaws.com"
```

The URL shown is an example value, and Viktor replaces it with the address of his gateway. Developers who have no custom endpoint or gateway can leave the variable unset, because it is not required for enabling Amazon Bedrock in Claude Code.